Talking to a background session in Claude Code, rather than typing to it, is possible from two places: the dispatch input and a peek-panel reply. With either one focused, keep the push-to-talk key pressed while speaking. The condition is that voice dictation runs in hold mode, where recording lasts as long as the key is down. Both inputs belong to agent view.